**The `on_hold` field in `ConnectionTokens`**

`on_hold` is a flag on the stored tokens in Anthropic's full refresh sample for Linked billing (Claude Platform OAuth, beta). In Python:

```python
on_hold: bool = False  # True: the refresh token might have been used
```

The sample sets it before the refresh token leaves the process, so a crash can't lead to a second send. TypeScript, Java and PHP call it `onHold`; C# and Go use `OnHold`. A lock for each customer backs it up, held from reading the stored tokens until the new ones are stored. When only the secret store write fails, the write is repeated and the refresh isn't.